**How do I expose my Python Claude support chatbot so a website can talk to it?**

Develop a simple API wrapper around your code. You can use Flask or FastAPI, for example, to wrap it into an HTTP service. Those two frameworks are examples and not a requirement. The service could accept the user input and return the Assistant response, meaning Claude's reply, in its entirety. It can also have three further characteristics: Server-Sent Events (SSE) for real-time streaming from server to client, caching to improve response times and reduce unnecessary API calls, and context retention for users who navigate away and return. With the wrapper built, add a user-friendly web UI for customers to interact with the agent.